# Troubleshooting: web tools return nothing in a Claude Managed Agents session

**Symptom.** A Managed Agents job that needs live data, such as current competitor prices, gets no web pages or search results.

**Check the agent's tool switches.** The built-in `agent_toolset_20260401` includes `web_search` and `web_fetch`. A job that reads the live web needs both set to `enabled: true`. An agent copied from a coding example may have them off. In the TypeScript SDK, the entry in the `tools` array of `client.beta.agents.create` (a beta method) should look like this:

```typescript
{
  type: "agent_toolset_20260401",
  default_config: { enabled: true, permission_policy: { type: "auto" } },
  configs: [
    { name: "web_fetch", enabled: true },
    { name: "web_search", enabled: true },
  ],
}
```

**Check the environment's networking.** Suppose the environment was created with this setting:

```typescript
networking: { type: "limited", allow_package_managers: true, allow_mcp_servers: true }
```

It is `limited` and lists no hosts. In that mode the two web tools can reach only what appears in `allowed_hosts`, so with no hosts listed they produce no page and no search result even when enabled. Add each site that the job reads to `allowed_hosts`. A host on that list also becomes reachable from the sandbox.

**If the sites aren't known ahead of time.** The other networking mode is `unrestricted`. Its effect goes beyond the web tools, because the entire sandbox gets full outbound access. When building for someone else, present the option with that warning and let them decide. If they accept, leave secrets and sensitive files out of the sandbox.